# The Message Batches API: anatomy of a batch

The Message Batches API on Claude Platform processes many Messages API requests at once. An application sends the whole set in a single call to `POST /v1/messages/batches`, the Create a Message Batch endpoint. Processing begins immediately after the batch is created, and a batch can take up to 24 hours to complete.

The request body holds an array named `requests`, which needs at least 1 item and accepts at most 100,000. Every item is an individual request to create a Message, and it has two parts:

- `custom_id` is a string that the developer chooses. It must be unique within the batch, 1 to 64 characters long, and match `^[a-zA-Z0-9_-]{1,64}$`, so only letters, digits, underscores and hyphens are allowed.
- `params` is an object with the Messages API creation parameters for that one request.

```json
{
  "requests": [
    {
      "custom_id": "review-001",
      "params": {
        "model": "MODEL_ID",
        "max_tokens": 256,
        "messages": [{"role": "user", "content": "Hello, Claude"}]
      }
    }
  ]
}
```

`MODEL_ID` is a placeholder for the model that will complete the prompt.

The `custom_id` matters because results may be given out of request order. The ID is what connects a result to the request that produced it.

Inside `params`, three fields are required: `max_tokens`, `messages` and `model`. The example above carries only those three. Optional fields include `cache_control`, `container`, `diagnostics`, `inference_geo`, `metadata`, `output_config`, `service_tier`, `speed`, `stop_sequences`, `stream`, `system` and `thinking`. Since each item has its own `params`, these are set request by request.